**Q: If I add the NumbersGame Ramp plugin to Claude, I can have Claude approve and pay my clients' Ramp bills and push them into QuickBooks, right?**

No. The NumbersGame Ramp plugin for Claude is read-only. According to its listing, it never creates, approves, pays or changes anything in Ramp. It also doesn't take over the syncing: Ramp's own accounting sync keeps doing that job. What the plugin gives an accounting firm is a way to look at a client's Ramp business next to the client's QuickBooks Online or Xero books. Claude can show you that a bill is waiting on an approval, for example, but the plugin will not grant that approval or pay the bill.